`browser.toolResult(call)` in the Anthropic TypeScript SDK, and `browser.tool_result(call)` in the Python SDK, answer one member call from Claude in a loop that has no tool runner. Here `browser` is your driver for the beta browser toolset and `call` is a `tool_use` block addressed to it. TypeScript code awaits the method. The block it returns joins the turn's results, which travel back to Claude as the next `user` message. A `ToolsetUsageError` is not caught by the method and reaches your code.

```typescript
const result = await browser.toolResult(call);
results.push(result);
// after the turn's calls are handled:
messages.push({ role: "user", content: results });
```